Four values explain why Anthropic viewed or preserved customer content under Access Transparency on Claude Platform: `safety_review`, `incident_response`, `policy_violation_investigation` and `csae_report`. The list is closed, and Anthropic has said it will revise its Access Transparency documentation should another value be added. On Compliance API Activity Feed events of type `anthropic_access` (a human view) or `cmek_preserve` (a preservation), the field holding this value is `reason_code`.